While preparing for an audit, a metrology technician finds a micrometer whose calibration sticker ran out a while ago. The tool has been in daily use, and she wonders whether only today's measurements are in doubt.

The `ncr-writeup` skill in Anthropic's Claude for Manufacturing plugin answers this case directly. When a gage's calibration has lapsed, every inspection that gage performed since the lapse is suspect. That follows from the skill's method of reasoning outward from the suspected cause to everything it could touch. The skill describes a lapsed gage as "one of the most common audit findings there is," and warns that the scope is usually much larger than anyone first assumes. Her nonconformance report therefore reaches back to the lapse and covers each inspection made with that micrometer since then.